Noor, a platform engineer, wrote a `PreToolUse` hook that stops her team's agent from running risky shell commands. The blocking works, yet her live feed of refused calls never shows those blocks. She has tried several permission configurations with the same result.

No configuration will change this. Her feed relies on `SDKPermissionDeniedMessage` (`type: "system"`, `subtype: "permission_denied"`) in the TypeScript Agent SDK, and in every setup that event skips denials decided on the `PreToolUse` hook path. Two cases fall under the gap: the hook denies the call itself, or the hook answers allow or ask and a deny rule overrides that decision.

For the first case, Noor can write to her feed from the hook's own code whenever it denies a call. For a record of the run, `permission_denials` on the result message is the authoritative one, as the event is also best-effort.